On his first day with the Claude Agent SDK, a data analyst named Omar connects a database server keyed `db` in Python. He asks for last month's order count. Claude can see a `query` tool, but the query never runs, and Omar starts rechecking his connection details.

The missing piece is permission. MCP (Model Context Protocol) tools need explicit permission before Claude can use them. Without it, Claude sees that the tools exist but can't call them. Adding a server and approving its tools are two separate steps, and `allowed_tools` does the second:

```python
options = ClaudeAgentOptions(
    mcp_servers={
        # your servers
    },
    allowed_tools=["mcp__db__query"],
)
```

The entry uses the full tool name, in the form `mcp__<server-name>__<tool-name>`. In the TypeScript SDK, the same option is spelled `allowedTools`.